The file `partner-built/zoom-plugin/skills/websockets/references/events.md` in Anthropic's knowledge-work-plugins GitHub repository is the WebSockets event reference of the partner-built Zoom plugin for Claude. Titled "WebSockets - Event Types", it documents the events available via Zoom WebSockets. Each meeting event gets a short statement of what triggers it and a sample JSON payload, and the `recording.started` and `recording.stopped` events are documented the same way.